**Arrow-function fields in TypeScript browser drivers**

Arrow-function fields are the wrong way to write browser actions in a TypeScript driver for Claude. The SDK discovers those actions, known as members, on the prototype of your `BetaAbstractBrowserToolset20260801` subclass, which means each one has to be a method. One naming rule applies as well in TypeScript: the member called `type` in the browser use tool is written `type_` in the class. Both rules apply to the browser toolset class, which is in beta.